`/btw` is a built-in Claude Code command for asking a quick side question. The question is not added to the main conversation, and it does not consume context, the limited amount of text (prompts, replies and files read) that the model can hold at once. The main thread of work stays as it was before the question.